**Fixing `Its agent definition was not restored` with the trust dialog**

In Claude Code, this notice means a stopped agent team teammate was brought back without its subagent definition. When the stated reason is an untrusted folder, the fix has three steps. Look in the `--debug` log for the folder it names, start Claude Code in that folder, and accept the trust dialog:

```bash
claude
```

Claude Code re-applies the definition the next time it brings the teammate back. The lead session can keep running and needs no restart. Accepting the dialog for a parent folder instead won't work.